**Claude saved a Slack draft overnight and never asked me. How do we make it ask first?**

That behavior is expected in Claude Desktop on 3P 20.12914.0 or later. When Slack's own MCP server has no policy entry for `slack_send_message_draft`, Claude saves drafts in the user's own Slack without a prompt, scheduled runs included. Sending a message is different and follows the approval rules of any other tool.

An administrator can require a prompt before each draft, in every mode and in scheduled runs, through the server's `managedMcpServers` entry:

```json
"toolPolicy": {
  "slack_send_message_draft": "ask"
}
```

Setting `mcpWriteToolsAlwaysAllowEnabled` to `false` won't do the whole job, because that key adds no prompt in Auto mode.